**Q: 5m vs 1h cache on Claude Sonnet 4.6: is reading pricier for one, writing pricier for one, or what?**

The duration shows up in the write price. Prompt caching on Claude Sonnet 4.6 has three rates, each per million tokens (MTok):

| Operation | Price |
| :---- | :---- |
| 5-minute cache write | $3.75 / MTok |
| 1-hour cache write | $6 / MTok |
| Cache read | $0.30 / MTok |

Both writes cost more than the model's base input price of $3 / MTok, and the 1-hour write is the more expensive of the two. A cache read is listed at a single rate, $0.30 / MTok, which is 10% of the base input price of Claude Sonnet 4.6. That percentage differs by model, so don't carry it over to other Claude models unchecked.